Reading lead-form submissions, researching competitor ads, spotting wasted spend, examining audiences and placements, and catching creative fatigue are all tasks that one Claude marketplace listing claims for its plugin. The same listing adds reporting on four figures: spend, return on ad spend (ROAS), cost per acquisition (CPA) and click-through rate (CTR). These are the stated capabilities of Adspirer Social Ads, Adspirer's plugin for Meta Ads and TikTok Ads.